# Study cards: tool choice, call format and availability for Claude computer use

**Card 1. A task only fills in forms on websites. Which Claude tool fits best?**
The browser use tool. Its member tools work on the page itself, reading it and acting on it, with no full desktop environment. The computer use tool gives Claude screenshot, mouse and keyboard control of a desktop.

**Card 2. What does this block ask for?**

```json
{
  "type": "tool_use",
  "id": "toolu_01WkoTUvSHDzTBu2xnGk8Ep8",
  "name": "left_click",
  "toolset_name": "computer",
  "input": { "coordinate": [512, 742] }
}
```

A call to the member tool `left_click`. The field `"toolset_name": "computer"` identifies the computer use toolset.

**Card 3. What is a batch action?**
Several computer use `tool_use` blocks arriving in one turn, which happens often.

**Card 4. Which SDK languages have a computer toolset class?**
Python and TypeScript, in beta, for `computer_toolset_20260801`. The alternatives are a partner's integration or handling the calls yourself.

**Card 5. Can Claude Managed Agents use the tool?**
Not currently.

**Card 6. Where is it listed as stable?**
Microsoft Foundry, Claude Models on Google Cloud (both Anthropic managed and Google managed), Claude Platform on AWS, Amazon Bedrock, Amazon Bedrock (bedrock-runtime) and the Claude API.

**Card 7. Which Claude 5 generation models are listed as supported?**
Fable: `claude-fable-5`, `claude-fable-5-1`, `claude-fable-5-2`. Mythos: `claude-mythos-5`, `claude-mythos-5-1`, `claude-mythos-5-2`. Opus: `claude-opus-5`, `claude-opus-5-5`, `claude-opus-5-6`. Sonnet: `claude-sonnet-5`, `claude-sonnet-5-5`, `claude-sonnet-5-6`. Haiku: `claude-haiku-5-5`. The accepted tool version depends on the model.